Collibra is listed as a plugin in the Claude marketplace, where it carries the tagline "Context and control for AI." The plugin is built around Collibra's MCP server, the component that connects AI assistants to an organization's enterprise data intelligence platform. Its marketplace page, at claude.com/marketplace/plugins/collibra, has an "Add to Claude" link and names 24 tools that the server provides.